A self-employed carpenter bought shares of the same company several times over the years in his Public account, and now he wants to see those purchases separately while he gets his paperwork in order. The term for such a batch is a tax lot: shares acquired together in one purchase. Public Holdings, the connector that brings a Public investment portfolio into Claude, has three tools for tax lots. The first is `get_tax_lots`. The second, `get_tax_lots_csv`, has CSV in its name, the comma-separated text format that spreadsheets open. The third is `get_tax_lots_for_symbol`, where a symbol is the ticker that identifies an asset. Since his question is about a single company, the name that matches it most closely is `get_tax_lots_for_symbol`.